**We have several Anthropic organizations. Does it matter which one I link our AWS account to for Bedrock ZDR? I assume I can just unlink it if I choose wrong.**

It matters, and that assumption is mistaken: unlinking an AWS account isn't something you can do yourself. When you set up zero data retention (ZDR) for end customers on Amazon Bedrock, link the account to the organization on the Claude API where your user profiles are held.

One case needs a different route. If your user profiles live on Claude Platform on AWS, ask your Anthropic account team how to get ZDR.